**Q: Approval for the customer's second Claude organization went through. What has to be updated in my database, and does anything get left behind?**

Overwrite the stored `connection_id` with the new one. That ID names the connection, the record that ties a customer's Claude organization to their user profile in your organization. If you use the customer's OAuth tokens, store the new ones as well. The user profile stays the same, and it shows as **Linked** again, now through the other organization.

The spend cap gets left behind. The cap that the first organization had for your app doesn't carry over to the other organization. All of this describes Linked billing in Claude Platform OAuth, a Beta Service whose endpoints, parameters and behavior can change, and which might not be suitable for production use.